**We need Claude to work in a specialized field. Isn't the case for prompt engineering over fine-tuning just that it's cheaper and quicker?**

For domain adaptation, the key advantage lies elsewhere. A reference answer in the Claude Cookbook's retrieval augmented generation (RAG) guide (July 2, 2024) says that prompt engineering lets you adapt a model to a domain by supplying domain-specific context in the prompt, with no retraining of the model.

The guide's recorded evaluation shows the difference. A generated answer listed resource efficiency, cost and speed as the advantages of prompt engineering over fine-tuning. The judge, Claude 3.5 Sonnet, marked it incorrect because it missed the core point of easy domain adaptation through contextual prompts.